A backend engineer has spotted a flaw in an example notebook and would sooner fix it herself than just report it. She needs to know how to set up her machine, what style to follow, and what tests are expected.

The Issue & Contribution Guidelines for Claude Cookbooks (anthropics/claude-cookbooks on GitHub) send code contributors to another file in the repository, CONTRIBUTING.md. The guidelines say it covers four topics: development setup instructions, code quality standards, pull request (PR) guidelines, and testing requirements. Those answer each of her questions. The guidelines also name CONTRIBUTING.md as the place that describes the PR review process, so she should read it before she writes her fix.